Code completion that shows no builder on a Claude API type doesn't always signal a mistake. In the Anthropic Java SDK, union types are among the exceptions to the builder pattern: they lack a builder, and their instances can't be turned back into one through `toBuilder()`. To get a union value, call a static method on the union class itself. For the union `ContentBlockParam`, one such method is `ContentBlockParam.ofText()`.